Editing a memory in the store while a self-hosted Claude Managed Agents session (beta) sits idle won't update that session's local files. At the moment the session went idle, an SDK worker (`EnvironmentWorker`) sent changed files up, and it fetched and deleted nothing. In the absence of tool calls, the next sync is the final one, followed by removal of the store directories that the worker made. That final sync starts either when the session ends or when idleness has lasted for the worker's idle limit, a configurable value that is 60 seconds by default.